**`claudeMdExcludes` and symlinked rules files in Claude Code**

`claudeMdExcludes`, the Claude Code setting for skipping instruction files by path or glob pattern, also handles rules files reached through a symlink. It makes no difference whether the file itself or its directory is the link. A pattern may be written against the file's path under `.claude/rules/` or against its link target, and a match on either path excludes the file. Before v2.1.239, only a pattern that matched the link target excluded it.